**Q: One image, a 12-second spoken script. That's an image-to-video job, so Seedance I2V in QuickDesign, right?**

It isn't. The QuickDesign CLI skill uses Seedance 2.0 R2V (reference-to-video) rather than Seedance 2.0 I2V even when the spoken script is 15 seconds or less, and R2V accepts a single `--reference-image`. Run `quickdesign video generate --provider seedance` with your aspect ratio, duration, resolution and output file. The skill's prompt skeleton names `@Image1`, states the action, quotes the speech and then adds "No music score. No subtitles or on-screen text."

```bash
quickdesign video generate \
  --provider seedance \
  --reference-image ~/path/to/source.png \
  --aspect-ratio 9:16 --duration 12 --resolution 1080p \
  -o ~/output.mp4 --wait \
  -p '@Image1 in the same setting. <action>. He/She says: "..." No music score. No subtitles or on-screen text. Vertical 9:16 format.'
```